Claude Sonnet 4.6, a legacy Claude model with the Claude API model ID `claude-sonnet-4-6`, was released on February 17, 2026. Its retirement is set for not sooner than February 17, 2027. That second date is the earliest point at which the model can be retired, and it falls one year after the release date.